**Why Claude Desktop on 3P may bypass a corporate launcher**

When Code sessions in Claude Desktop on 3P start Claude Code directly instead of through the organization's launcher, one possible cause is that the launcher was never turned on in Claude Desktop's configuration. Another applies to devices whose managed profile sets `bootstrapUrl`: the bootstrap server's response left the setting out, which disables the launcher. In both cases the setting is `claudeCodeProcessWrapperEnabled`. It needs the value `true` in the configuration, and the bootstrap server, where one is used, must include it in its response.